The file a user uploads and the file a project stores are distinct. In claude.ai's new projects experience, attaching a document to a message gives the project a separate copy of it. Getting rid of that copy, or of the entire project, therefore may not get rid of the user's upload. Claude Enterprise organizations meet this gap with two Compliance API endpoints: Delete file for the single copy, and Delete project for the project as a whole.